A junior engineer is writing a helper that looks up one past change to an agent's saved notes. He has several identifiers in a spreadsheet and is unsure which two belong in the URL.

The beta Retrieve a Memory Version endpoint of the Claude API takes two path parameters, both strings, and their prefixes tell them apart. `memory_store_id` is the ID of the memory store that holds the version, and it begins with `memstore_`. `memory_version_id` is the ID of the version to fetch, and it begins with `memver_`. A memory version is one recorded change in a memory's history.

They go into the path in this order:

```
GET /v1/memory_stores/{memory_store_id}/memory_versions/{memory_version_id}
```

He puts the `memstore_...` value in the first slot and the `memver_...` value in the second.